An above-level social studies task can qualify as a genuine extension in four ways, and one is enough. Students might produce something new, like a civic proposal, a counterargument, a historical argument or a map with a claim. They might take on a real analytical demand from the forward-progression standard instead of merely its vocabulary. They might face a scholarly debate, interpretive tension or methodological question about "how do we know." Or they might move from sourcing or describing to corroborating, evaluating or constructing an argument, a Bloom / Webb DOK shift. Anthropic's `k12-lesson-differentiation` skill defines these four extension types in rule R7.